An analyst hands his manager a draft about a possible acquisition, and the manager circles a line that only names three big customers and asks what it means for the deal. S&P Global's tear-sheet skill anticipates this in its Corporate Development (Corp Dev) format. The reference says that listing "Customers: Microsoft, JPMorgan, Google" without context is useless. Its Strategic Fit Analysis is organized into three buckets: Customer Overlap, Technology / Product Complement, and Competitive Displacement. Each bucket must be 2-3 sentences of analytical reasoning and must explain what the overlap or complement means for an acquisition. To fix the draft in that format, the analyst would sort his findings into the three buckets and replace each bare list of names with an explanation of its consequence for the deal.